After changing a Plugin's served version in the Claude Enterprise Plugins API, a caller can inspect the outcome in the response itself. An HTTP 200 marks success, and the body carries `served_version_id`, `served_version_pinned` and `latest_version_id`. It also holds `id`, `name`, `display_name`, `components`, `content_scan`, `marketplace_id` and `owner`, among other fields. This body is the Plugin object, the return value of the Update Plugin endpoint.